On Tuesday, a public library's developer changed an overdue-book reminder agent from daily to weekly and paused a second timed job. On Friday the library restores Monday's backup of self-hosted Claude Managed Agents, taken on 0.20.0 or later, and assumes both changes still apply.

They don't. These timed jobs are scheduled deployments, and after a restore they run on the schedules stored in the backup, even if someone archived, paused, or edited them later. The reminder is daily again and the paused job is active. The way to prevent those runs is to pause all scheduled deployments in the restored database before a server starts:

```sql
UPDATE deployments SET paused = TRUE, next_run_at = NULL
  WHERE archived_at IS NULL AND NOT paused RETURNING id;
```

On Kubernetes, the developer runs it connected to `<database>` as `<role>`, the names in the connection string, and saves the output, which lists the paused IDs.